A Claude API request that includes a structured outputs schema and targets a Claude 5.5 or earlier model, including Claude Mythos Preview, is not switched to a model later than Claude 5.5 unless that model is named explicitly. Two mechanisms that a developer might expect to cause the switch leave it undone: using a model alias, and setting server-side fallback to `fallbacks: "default"`.